**One line for refusals, three lines for dialogs**

If a driver for the browser toolset (beta, Anthropic Python and TypeScript SDKs) dismisses five native dialogs between state reports, Claude reads a line for each of the first three and then a count of the other two. If it blocks several navigations, Claude reads a single line covering them all, without any URL. This text sits outside the `browser_state` block, because the entries behind it aren't API state changes. Those entries are `BetaDialogDismissed` and `BetaNavigationRefused`.